To let one Claude API stream stay quiet for longer than five minutes without failing, give that call its own idle allowance. The Anthropic Ruby SDK takes the allowance in seconds, or `nil` for no limit at all, through `stream_idle_timeout`, which the client accepts as well as `request_options`. Check for a configured `timeout` too, because that separate limit ends a stream that exceeds it whatever the idle setting says.

```ruby
anthropic = Anthropic::Client.new
stream = anthropic.messages.stream(
  max_tokens: 1024,
  messages: [{role: "user", content: "Hello, Claude"}],
  model: Anthropic::Model::CLAUDE_OPUS_5_6,
  request_options: {stream_idle_timeout: 900} # 15 minutes
)
```